An agent that browses the web with an Opus model can stay on Claude Opus 4.8, Claude Opus 5, or Claude Opus 5.5 whether it runs on Claude Platform on AWS, Amazon Bedrock (bedrock-runtime), or Microsoft Foundry (hosted on Azure). All three platforms list those versions for the browser use tool via the Messages API. A fourth Opus version appears on the two AWS options but is missing from Microsoft Foundry (hosted on Azure): Claude Opus 5.6.